A theater's props department has an assistant that checks item records and lender records. Its developer would like it to weigh each result before requesting the next one. His current idea is to inject a "stop and review" message from code after every lookup.

A system prompt can make that request once. Anthropic's inventory agent tutorial for the Claude API pairs adaptive thinking, which lets Claude reason before acting, with a short instruction to reflect. In the Python SDK:

```python
SYSTEM = (
    "After each tool result, reflect on what it shows and "
    "plan your next step before you act."
)

response = client.messages.create(
    model="claude-opus-5-6",
    max_tokens=16000,
    thinking={"type": "adaptive", "display": "summarized"},
    system=SYSTEM,
    tools=[get_record],
    messages=messages,
)
```

The same `system` value goes on every request in the tool loop, alongside the `get_record` lookup tool. The prompt asks for reflection, but claude-opus-5-6 can still skip a thinking block when the next step is obvious.